# Which Get Skill Version Request Fits Your Platform?

Get Skill Version, part of the beta Skills API, retrieves one version of a skill. Every platform's URL ends in `/v1/skills/$SKILL_ID/versions/$VERSION` and every example sends `anthropic-version: 2026-10-21`. The host, the path prefix and the credentials differ, so choose the request by where you access Claude.

**If you call the Claude API directly,** send your API key as a bearer token:

```bash
curl https://api.anthropic.com/v1/skills/$SKILL_ID/versions/$VERSION \
    -H 'anthropic-version: 2026-10-21' \
    -H "Authorization: Bearer $ANTHROPIC_API_KEY"
```

**If you work on Claude Platform on AWS,** sign the request with AWS SigV4 and name the workspace in a header:

```bash
curl https://aws-external-anthropic.$AWS_REGION.api.aws/v1/skills/$SKILL_ID/versions/$VERSION \
    -H 'anthropic-version: 2026-10-21' \
    --aws-sigv4 "aws:amz:$AWS_REGION:aws-external-anthropic" \
    --user "$AWS_ACCESS_KEY_ID:$AWS_SECRET_ACCESS_KEY" \
    -H "x-amz-security-token: $AWS_SESSION_TOKEN" \
    -H "anthropic-workspace-id: $ANTHROPIC_AWS_WORKSPACE_ID"
```

**If you use Google Cloud (Anthropic managed),** place the project and the workspace ID inside the URL and authenticate with a gcloud access token:

```bash
curl https://claude.googleapis.com/v1/projects/$ANTHROPIC_GOOGLE_CLOUD_PROJECT/locations/global/workspaces/$ANTHROPIC_GOOGLE_CLOUD_WORKSPACE_ID/invoke/v1/skills/$SKILL_ID/versions/$VERSION \
    -H 'anthropic-version: 2026-10-21' \
    -H "Authorization: Bearer $(gcloud auth application-default print-access-token)"
```

**If your access is through Microsoft Foundry,** address your Foundry resource's host, add `/anthropic` ahead of the route, and put the key in an `api-key` header:

```bash
curl https://$ANTHROPIC_FOUNDRY_RESOURCE.services.ai.azure.com/anthropic/v1/skills/$SKILL_ID/versions/$VERSION \
    -H 'anthropic-version: 2026-10-21' \
    -H "api-key: $ANTHROPIC_FOUNDRY_API_KEY"
```

The workspace is handled differently in each case. AWS takes it in the `anthropic-workspace-id` header, Google Cloud takes it as a path segment after `workspaces/`, and the Claude API and Foundry requests above name no workspace. Two of the four requests use `Authorization: Bearer`, but with different tokens: an Anthropic API key on the Claude API and a gcloud token on Google Cloud.